After a network drop, Yuki's build-watching agent needs to continue from where it stopped. She has been saving the time of the last message that her MCP server sent and guessing a restart point from it.

The MCP Events extension (SEP-3415, Final, created 2026-10-05) provides a position marker for this. An `EventOccurrence`, the structure of one delivered event, has an optional `cursor` field of type string or null, which holds the subscription position after that event. The value is opaque and server-defined, and it lets a client resume after a disconnect.

Where Yuki reads it depends on the delivery mode. Push and webhook deliveries carry `cursor` on the individual event. Poll does not, because an `events/poll` response carries one cursor at the response level. Replay is optional per event type, and the field is `null` when the type does not support replay.